# Comparison: The Two Optional Connectors of the Common Room Plugin

The Common Room plugin, a partner-built plugin for Claude in the anthropics/knowledge-work-plugins GitHub repository, has two optional connectors. One links a calendar, and the other links a conversation intelligence tool, which supplies the transcript and analysis of a call. They differ in which skills use them, what they contribute and what happens when they are missing.

| | `~~calendar` | `~~conversation intelligence` |
|---|---|---|
| Skills that use it | call-prep and weekly-prep-brief | call-prep |
| Contribution to call-prep | Attendee names, pulled automatically from upcoming meetings | Transcript and analysis, used to log what came out of a call |
| Contribution to weekly-prep-brief | All external meetings scheduled in the next 7 days | Not listed for this skill |
| If nothing is connected | Both skills ask the user for meeting details manually | The skill asks the seller for notes |

The calendar looks ahead to meetings that have yet to happen, while conversation intelligence deals with a call's outcome. The call-prep skill is the one that draws on both. In each case, the fallback is a request to the person using the plugin, for meeting details in one case and for call notes in the other.

For conversation intelligence, Zoom is the included server and connects via MCP (Model Context Protocol). Gong is named as another option in that category.